`tools/tfcompat/` is a directory in the GitHub repository anthropics/terraform-provider-anthropic that holds the provider's breaking-change check. The repository's `breaking-changes` CI job runs this check on every pull request. The provider it tests is the Anthropic Terraform provider, a public beta that manages an Anthropic organization and its Claude Managed Agents resources as code. The tool compares how the provider behaves before and after the proposed change.